**Q: With strict mode on, I can run any tool call in a Claude response without looking at why it stopped, right?**

No. The guarantees of strict tool use (`strict: true` on a Claude API tool definition) depend on the stop reason, which is the value that tells you why the response ended. When it is `tool_use`, two things hold:

1. The `input` field of the `tool_use` block strictly follows the tool's `input_schema`.
2. The tool `name` is always valid, meaning it comes from the tools you provided or from server tools.

Other stop reasons carry no such promise. In rare cases a response stops with `schema_enforcement_failed`, and you should discard it without running its calls. When streaming, run tool calls only if the stream ends with `message_stop` and the stop reason is `tool_use`.